**Allowed API paths**, a setting on authorization server connections in Claude Tag federated agent access, restricts which characters a path may use. A path can't contain spaces, non-English letters, `..`, `//`, a part ending with a dot, or any of `%`, `?`, `#`, `;`, `@`, `+`, or a backslash. These character rules are current behavior and may change. An asterisk has no wildcard meaning here: `*` matches only a literal `*`.